**Why one generic remove function does not fit Managed Agents**

Getting rid of a resource in Claude Managed Agents (beta) takes a different call depending on what the resource is. An environment, session, vault, credential or memory store offers a choice between deleting and archiving. A session resource or a single memory can only be deleted. An agent, a session thread or a deployment can only be archived, and for an agent that step cannot be undone. A memory version supports neither operation, and its one related method is `redact`, called in Python as `client.beta.memory_stores.memory_versions.redact`.